Before a regional freight company approves its new dispatch assistant, the operations director asks the lead developer for a one-slide overview of which Claude models are on the table. His first draft is a jumble of names copied from old chat threads.

The current, recommended Claude models sort into five families, and all 18 have the status Active:

| Family | Versions |
|---|---|
| Claude Fable | 5.2, 5.1, 5 |
| Claude Mythos | 5.2, 5.1, 5 |
| Claude Opus | 5.6, 5.5, 5, 4.8, 4.7, 4.6 |
| Claude Sonnet | 5.6, 5.5, 5, 4.6 |
| Claude Haiku | 5.5, 4.5 |

One row needs a footnote: the three Claude Mythos models are available to verified organizations only, so an unverified freight company should strike them from its candidates. For live data such as each model's limits, the developer can query the Models API, which in the Python SDK is `client.models.list()`.